# Questions and answers: existing conversations and Claude Sonnet 5.6

**What does "append-only" mean for a Messages API application?**
It means adding turns without changing what came before. On Claude Sonnet 5.6, sending back a thinking block starts a prefix check of the system prompt, tools and earlier messages. A mismatch yields a 400 error by default.

**What preparation comes before the switch?**
Audit your code for edits and replace each one. Instructions and tools can be changed in ways that involve no edit. An MCP server whose tool list can change should have that list pinned.

**The Claude Agent SDK keeps my history. Do I still have work?**
Possibly not. With a product like that managing history, there might be nothing to change.

**My conversations run on Claude Haiku 5.5 or Sonnet 5.5. Can I update the tools mid-conversation while migrating?**
Save system prompt and tool updates for new conversations, since thinking blocks from those models fall under the check too. A conversation in progress that has an edit or requires one can finish on its current model, or you can drop its failing blocks.

**What if I start from Claude Sonnet 5, Sonnet 4.6, Sonnet 4.5, Sonnet 4 or Haiku 4.5?**
Prompt and tool changes can happen at the moment you switch. Also drop the failing blocks in any conversation that already contains blocks from a model with preserved thinking.